An outdated worker and a missing webhook are two things to plan for before combining session features in Claude Managed Agents, which is in beta under the `managed-agents-2026-04-01` header. Update the worker of a self-hosted sandbox first, and do not assume that session webhooks fire for every call. Both features remain supported, as do web fetch, MCP servers, OpenTelemetry spans, scheduled deployments, defined outcomes, workflow runs, subagents and advisors, session budgets and permission policies, subject to feature-specific rules. The feature that all of these work with is async tools.